Roughly one patch in seven from a brewery-inventory app's coding agent still needs a human rescue, and the developer wants to know the price of bringing in a second, stronger model. The agent runs Claude Opus 5.5 with its settings unchanged.

An advisor pairing is the matching architecture on Claude Platform: the executor model works the task and consults an advisor model along the way. On September 19 to 20, 2026, Anthropic ran a Claude Opus 5.5 executor at `high` effort with the released Claude Fable 5.1 as advisor on its internal 370-task agentic-coding benchmark. It made five attempts per task, and 1,845 were scored after one task failed its setup check.

The pairing scored 90.1% at $2.92 USD per attempt. Claude Opus 5.5 alone at its default `medium` solved 86.6% at $0.84 USD. The gain was 3.5 points for about 3.5 times the money.